**Timeline: host-side changes made by Anthropic Sandbox Runtime (srt)**

Some filesystem restrictions in Anthropic Sandbox Runtime (srt) leave traces outside the sandbox. On Linux the cause is that bubblewrap can deny a path only by mounting over it, so a `denyWrite` path that is absent under a writable directory needs a mount point first.

**At wrap time (Windows drive under WSL 2).** On `/mnt/c`, a 9p mount, the Windows ACL (access control list) decides what can be created and Linux is told nothing of it. There the library creates the mount point itself while wrapping the command instead of leaving it to bubblewrap. A file deny in a folder that takes subfolders but no files, such as `C:\`, is covered by an empty directory.

**While a sandbox is alive (Linux).** The mount point is an empty read-only file, or an empty directory for a missing intermediate component, and host tools see it. A denied `.git/config.lock` makes `git config` report "could not lock config file".

**At clean-up.** Linux mount points are removed afterwards. On a WSL 2 Windows drive they stay, even for a command never run, until `cleanupAfterCommand()` or `reset()`. On Windows itself, srt writes additive `(OI)(CI)` explicit access control entries (ACEs) for the `srt-sandbox` SID, ALLOW on `allowRead`/`allowWrite` and DENY on `denyRead`/`denyWrite`, and `reset()` removes them.

**After `SIGKILL` or an out-of-memory (OOM) death (Linux).** With no exit event, the mount points remain and nothing removes them later, since they look like the user's own empty files or directories or another running sandbox's mount points. Later commands bind such a path read-only and leave it until the user deletes it.